**Q: New to evals here. My Claude agent is supposed to resolve tickets, and good runs seem to involve searching the knowledge base. Can I just score whether it searched and optimize that?**

Score the outcome you want to improve, which here is whether the ticket gets resolved. "It searched the knowledge base" is a behavior you assume correlates with resolution, and an eval used for hill-climbing should measure more than an assumed correlate.

Hill-climbing means running a fixed eval, reading failures, changing the app and repeating to move a number, so the number needs to represent your real goal. A behavioral stand-in is acceptable when the true outcome is too expensive to measure every round, provided you say so up front and run the winning version on the real eval once at the end.